Legacy zero data retention (Legacy ZDR) may apply to the whole organization that carries a company's customer traffic for Claude. In that case it carries over to a new internal organization, the one for staff use, on one condition: the Enterprise Frontier Safeguards (EFS) terms must be accepted before the internal organization is created. EFS is in beta.